**The Claude Code Action migration guide, v0.x to v1.0**

The file `docs/migration-guide.md` in the GitHub repository `anthropics/claude-code-action` is the migration guide for Claude Code Action, a general-purpose Claude Code action for GitHub pull requests and issues. It covers the move from v0.x to v1.0. According to the guide, v1.0 introduces intelligent mode detection and simplified configuration, and it maintains backward compatibility for most use cases. The wording is "most use cases", and the same guide lists breaking changes in which older inputs were deprecated and replaced.